If a plugin marketplace's token command is being ignored and only the listed `headers` go out, look at where the command is declared. Claude Code disregards a header-generating command, the `headersHelper`, when it comes from the settings of a directory added with `--add-dir`. Both placements are treated the same way: a marketplace `url` source and a plugin entry written inline in that settings file. What remains is the file's own `headers` values.